# Python recipe: check the human review exemption from an EFS event

This recipe is for a platform that offers Enterprise Frontier Safeguards (EFS) on Claude Platform and wants to know whether a customer's traffic may use a workspace with Anthropic Human Review turned off. The feature that grants this is `human_review_exemption`, found in the user profile's `programs.efs.features`.

The trigger is a webhook payload shaped like this (IDs shortened):

```json
{
  "type": "event",
  "id": "whe_...",
  "created_at": "2026-11-20T17:02:41Z",
  "data": {
    "type": "user_profile.program_status_updated",
    "user_profile_id": "uprof_...",
    "id": "uprof_...",
    "organization_id": "org_..."
  }
}
```

In the code, `fetch_profile` is your own helper that calls `GET /v1/user_profiles/{id}` and returns the parsed JSON.

```python
def review_exemption_active(event, fetch_profile):
    data = event["data"]
    if data["type"] != "user_profile.program_status_updated":
        return None
    efs = fetch_profile(data["user_profile_id"])["programs"]["efs"]
    if efs["status"] != "active":
        return False
    return efs["features"]["human_review_exemption"]["status"] == "active"
```

Three lines deserve comment. The first check compares `data["type"]`, because the event's name lives there and the top-level `type` is merely `"event"`.

The lookup goes to `programs.efs`. A profile also has `programs.edc`, but that field reports Enterprise Data Controls, something a platform can't offer to its customers, so it is ignored.

The two status comparisons test different sets of values. The overall `status` can be `pending`, `active`, or `rejected`, whereas a feature's `status` is either `active` or `inactive`. For the full object definition, look up `user_profile_efs_program` on `user_profiles` in the API reference.